**The `session_writes_lost` system message**

`session_writes_lost` is a system message in the Claude Agent SDK for TypeScript, added in version 0.3.317. It follows the last result and reports that a full disk or a disk quota kept the CLI from saving the session transcript or `~/.claude.json`. Version 0.3.319 narrowed when it is sent: only when the CLI exits 0. A run that ends on an error result receives just the stderr line, without the message.